Someone who wants checking, credit card, loan, and investment balances in a single view, along with a way to ask an assistant about their own spending, can get both in Claude through Personal Finance. The feature only reads the accounts that are linked to it. Moving funds, managing them, or investing them is outside what it can do, and investment advice is not its purpose. It is a beta offered to US users on the Pro, Max, and Ultra plans.